The owner of a small bookshop chain asks her contractor a plain question: can the new assistant on our site go and look things up on the internet, and who decides what it is able to do?

The contractor built it on the reference agents in the `anthropics/commerce-agents` repository, where the tool list is a function of the config. Web search is governed by the `enable_web_search` setting, which is off by default. Turning it on adds the web search tool, and while it stays off the tool is absent from the list.

The same principle holds elsewhere. The SDK runtimes allow-list the registered tool names, and the manifests enable tools one by one. His answer is that the shop decides through configuration, and that the assistant has no web search until someone switches `enable_web_search` on.